# Design note: whose configuration wins in Claude Code 2.1.257

Settings reach Claude Code from project files, user settings, and managed sources such as MDM, `managed-settings.json`, and server-managed settings. The 2.1.257 release of September 1, 2026 revised how some of these interact.

## Two keys are no longer combined

Under `managedSourcesBehavior: "merge"`, two sandbox keys used to have their values combined across managed sources. The release changed that for `sandbox.credentials.awsPairs` and `sandbox.ripgrep`: each is taken whole from the highest managed source that sets it. An administrator who split either value over two sources should put the complete value in the higher one.

## A shadowed helper takes over immediately

A `policyHelper` defined in MDM or `managed-settings.json` can be shadowed at launch by a cached copy of server-managed settings. Previously, removal of those server settings mattered only at the next launch. After the change, the helper runs (or the program exits) as soon as the fetch reports the removal. When a helper refresh fails, `/status` shows it.

## Project files cannot select bypass mode

`defaultMode: "bypassPermissions"` became an ignored value in `.claude/settings.json` and `.claude/settings.local.json`, as `"auto"` is. It still works from user settings or managed settings, and `--permission-mode` remains available on the command line.

## The environment declares its exceptions

Auto mode, which approves actions without individual prompts, gained the Containment Escape rule. Cloud metadata-credential fetches, egress evasion, and cross-tenant reach lost their automatic approval, unless the environment marks them expected.